A chat interface that prints Claude's text live is exposed to responses that get stopped midway, and so is code that acts on a tool call or other partial output without waiting for the end. The same goes for an app that continues a conversation after an early stop, and for one that tracks the events of a Managed Agents (beta) session. Each of these needs to account for streaming refusals, the Claude Platform term for streams halted by a safety classifier.